A platform engineer has tuned one repository nicely for Claude Code: two skills, a lint hook, a research subagent, and an MCP server for the team database. Now a second repository needs the same arrangement, and other teams are asking for it. Copying the pieces over one at a time is his current plan.

A plugin replaces the copying. Plugins are the packaging layer of Claude Code: one plugin bundles skills, hooks, subagents, and MCP servers into a single installable unit. The trigger to build one is the moment a second repository needs the same setup.

Packaging answers both of his needs. He can reuse the setup across multiple repositories by installing the plugin, and he can distribute it to the other teams through a marketplace, the channel by which plugins are shared with others.